Trust is configured per endpoint when a self-hosted Claude Managed Agents server obtains short-lived model gateway tokens with `inference.credentials.supplier: oauth_exchange`. To name the certificate authorities for the HTTP callback that returns signed assertions, give a PEM file's path in `inference.credentials.assertion.auth.ca_file` (`CMA_INFERENCE__CREDENTIALS__ASSERTION__AUTH__CA_FILE`). To name those for the OAuth endpoint that exchanges an assertion for a token, use `inference.credentials.exchange.ca_file` (`CMA_INFERENCE__CREDENTIALS__EXCHANGE__CA_FILE`). The two are separate, neither is required, and both are unset by default. Note the nesting: only the callback's setting sits under an `auth` key.